**Q: If I start speaking another language in Claude's voice mode, it'll notice and switch by itself, right?**

No. Claude doesn't detect your language automatically in voice mode, its spoken back-and-forth conversation feature. Voice mode does work in many languages beyond English, but you have to tell it which one to use. You have two ways of doing that: pick the language in the voice mode settings before you start talking, or prompt Claude to make the switch. Keep in mind that support for languages other than English is in beta. If you plan to hold the whole conversation in another language, choose it in settings before you begin.